**Q: My understanding is that Zoom's immersive mode lets an app control the whole video area of a meeting, not just a corner of it. Is that right, and what do people build with it?**

That's right. In the Zoom Apps SDK Layers API, immersive mode takes over the entire meeting video area. The app decides where each participant's video appears, adds background images and overlays web content. The immersive-mode guide in the Zoom plugin, part of Anthropic's knowledge-work-plugins repository, names five use cases: podcast layouts, talk shows, classrooms, game shows and branded meetings. Its worked example is the first of these, a podcast layout with two hosts side by side over a custom background.